"Why can't I just label each dot on this slide as one kind of cell?" a pathologist asks after seeing Visium results from a tumor section for the first time.

Spatial transcriptomics technologies such as Visium capture gene expression at defined spatial locations, but many platforms have multi-cellular resolution. A single spot can therefore hold the combined signal of several cells. The scvi-tools skill in Anthropic's bio-research plugin handles this with DestVI, a deconvolution method that uses variational inference. DestVI does not give each spot a single label. It estimates the proportion of each cell type at every spot, and it needs a single-cell reference dataset to do so. For the pathologist, the result is a set of per-spot proportions, one for each cell type annotated in the reference, which can then be plotted on the tissue coordinates.